A design agency connects its project assistant to a task-board service through an MCP server, which needs an access token. The assistant also runs shell scripts, and the developer doesn't want any of them able to read that token.

Storing it as an MCP credential in a Claude Managed Agents (beta) vault fits. Vault secrets are kept outside the sandbox where `bash` and the file tools run, and an MCP credential never enters the sandbox at all. What limits the credential is the MCP server URL it is for, here the task-board server's address.

Two things stay outside this protection. The token's permissions must be limited at the service that issued it, and Managed Agents settings do not secure the MCP server itself.